A small online shop answers "where is my parcel?" questions with a Claude API agent that looks up an order, checks tracking and replies. After reading about runaway agent bills, the developer wants to add automatic history clearing, summarizing and helper agents.

These techniques belong to agent-loop hygiene: context editing (clearing old tool uses or thinking), compaction (server-side summarize-and-continue), client-side pruning of tool results, and subagents (nested loops that handle a step and report back). They affect cost only in deep loops where bulky results pile up turn after turn. A short loop like this one never triggers them, and the added machinery is pure overhead.

The developer should look at the workload's cost profile first. If it shows brief loops with small results, all four can be skipped, and prompt caching or batch processing of unattended jobs deserves the attention.